**Q: Files API and MCP connector are listed as missing on `bedrock-mantle`. So a Claude Managed Agents deployment on Bedrock can't have them either?**

That list can't answer the question. The unsupported features named for `bedrock-mantle`, the endpoint that serves the Messages API for Claude in Amazon Bedrock, describe that endpoint only and do not cover Claude Managed Agents.

Claude Managed Agents is available on Amazon Bedrock through an endpoint of its own. It also has its own client, its own setup and its own permission policy defaults. To find out what is unavailable there, read Anthropic's guide to Claude Managed Agents for Amazon Bedrock, which describes what differs, and check each feature that your agent needs against it.